The diagnostics reference of the ad-manager skill in Anthropic's Small Business plugin separates two patterns of rising cost. Rising spend with rising cost per result means the audience is running out, so more budget buys worse results, not more of the same. The reference calls this the most common misread in the whole discipline. Steady results with slowly rising cost per result usually mean auction pressure, which is competitors bidding more, and not a broken campaign. That second case is a pricing conversation, not an optimization one.